**Q: We're a commercial customer. When did Anthropic's Privacy Policy get better examples of its role when handling personal data for businesses like ours?**

That happened in the update effective December 17, 2024. Anthropic revised the wording of its Privacy Policy to give more relevant examples of the instances in which it acts as a data processor, meaning it processes personal data on behalf of its commercial users. Among other edits in the same update, Anthropic changed wording to better reflect the variety of ways people can interact with Claude, and named dictation as one such method.